Daniel turned down saving his client's holdings, read the finished review document, and changed his mind: the client is nervous about markets, and stress figures would help. He types, "Actually, add the risk numbers," and wonders whether he must start over.

He doesn't need to. In the `/pre-meeting` skill of Anthropic's Claude for Financial Advisors plugin, an advisor who hadn't agreed to the save but then asks for the analytics, or says yes after all, has given agreement. The reason is the closing chat message, which has already told him that the analytics run only on a portfolio saved in the portfolio analytics platform (for example BlackRock Advisor Center). The skill then tells Claude to save the portfolio, run the analytics and fold them into the prep file already written.